**Why a fresh session or sub-agent reviews well**

A fresh Claude Code session or sub-agent makes a useful reviewer of an unsupervised run because it has no stake in the approach that the run took. It comes to the changed code with no memory of how that code was built. As a result it catches the things that the original run talked itself past, and it finds what the author rationalized away.